**`/ship stop` in Claude Code**

`/ship stop` ends a watch, which is Claude's ongoing work on your pull request after `/ship`'s review or `/steward`. Type it at the Claude Code prompt in the session that runs the watch:

```text
/ship stop
```

The effect is delayed if Claude is working when you type it. In that case the watch ends when the current turn does, and whatever Claude pushes or posts during that turn still reaches the pull request. Press `Esc` to stop the turn as well.